A retry wrapper in a grant-proposal drafting tool resends any Claude API request whose draft is missing its closing budget section. The resent request is identical to the first, the drafts often arrive incomplete again, and every try is billed.

The wrapper should read the response's stop reason. A response that ends with `stop_reason: "max_tokens"` hit the request's `max_tokens` cap and was cut off mid-thought. It counts as a failed attempt and should not be retried at the same cap. The model never sees the `max_tokens` value, so a repeat gives it no signal to finish sooner.

Two changes address the cause. The developer can raise the cap and stream large responses, or specify the exact output shape in the prompt, ideally with an example, so the draft is shorter.